**Q: In the strip profile skill's financials quadrant, the header gets drawn before the table, right?**

That's the order in the example. The fsi-strip-profile skill (investment-banking plugin of Anthropic's anthropics/financial-services repository) builds the bottom-left quadrant of the 4:3 slide by first drawing an accent bar, a thin rectangle in the company's brand color, at x 0.3, y 3.7. Next comes the title "Key Financials & Valuation" in bold 14pt Arial. Only then is the PptxGenJS table added with `slide.addTable()`, below the header at `x: 0.45, y: 4.1, w: 4.3, h: 3.0`, with all positions in inches. The header code looks like this:

```javascript
slide.addShape(pptx.shapes.RECTANGLE, {
  x: 0.3, y: 3.7, w: 0.08, h: 0.25, fill: { color: 'E31937' }
});
slide.addText('Key Financials & Valuation', {
  x: 0.45, y: 3.7, w: 4.5, h: 0.3, fontSize: 14, bold: true, fontFace: 'Arial'
});
```